Model support for keep-tail compaction, the beta Claude API feature that summarizes older turns and resends recent ones verbatim, covers these IDs:

- Fable: `claude-fable-5-2`, `claude-fable-5-1`, `claude-fable-5`
- Mythos: `claude-mythos-5-2`, `claude-mythos-5-1`, `claude-mythos-5`, `claude-mythos-preview`
- Opus: `claude-opus-5-6`, `claude-opus-5-5`, `claude-opus-5`, `claude-opus-4-8`, `claude-opus-4-7`, `claude-opus-4-6`
- Sonnet: `claude-sonnet-5-6`, `claude-sonnet-5-5`, `claude-sonnet-5`, `claude-sonnet-4-6`
- Haiku: `claude-haiku-5-5`

All 18 are available on the Claude API. Amazon Bedrock supports a subset of them.